The results for a theatre's Claude-powered box-office chatbot show one line climbing and another lying flat. The climbing line covers the cases the team examined, which someone assembled from the worst scorers of the first run. The flat line covers the cases nobody opened.

In the eval hill-climbing workflow (`/claude-api hillclimb`), those groups are train, read by the analyzer that proposes changes, and test, which is held out. A healthy train gain beside a flat test score is the signature of a train slice selected for low scores. The analyzer saw only pathological cases and tuned for the tail. Such cases also regress toward the mean when re-run, so they tend to rise even without a fix. A split drawn at random and stratified by `tags[0]` avoids the problem.